**Searching contracts and managing obligations from Claude**

A team that keeps its contracts in Ironclad may want quicker answers about them, and may also want to manage the obligations those contracts contain. Both needs are covered by one entry in the Claude marketplace, which offers contract search in plain language alongside management of contractual obligations. That plugin is called Ironclad Contracts, and its page is claude.com/marketplace/plugins/ironclad.